Each time Claude uses a particular tool in a connected service, Sofia, an event planner, has to confirm the action. She would like to approve it once and for all, but the prompt offers no way to do that.

Her company's Claude Enterprise administrators have capped that tool at "Needs approval" through role-based connector permissions. For a tool with this cap, the personal approval menu in connector settings is limited to two choices, "Ask" and "Never." In a conversation, the approval prompt appears without an "Always allow" option. Sofia can keep being asked or refuse the tool, and lifting the cap is a matter for her administrator.

Administrators who verify a connector setup look for the same signs: ask Claude to use a "Needs approval" tool and confirm that the prompt has no "Always allow."